Dropping the beta header from file calls depends on which Claude API Go SDK version a project uses. The Files API has left beta and is reached through `client.Files` without any such header:

```go
meta, err := client.Files.Upload(ctx, anthropic.FileUploadParams{
    File: anthropic.File(f, "upload_me.txt", "text/plain"),
})
```

A project should check its SDK version before writing this call, where `f` is an opened file. The release it needs is 1.65.0 or later.